Two restaurant chains share one menu-updating agent, and each chain has its own login to a point-of-sale MCP server. The developer has stored each chain's login with Anthropic and now has to make sure that a run for the pizza chain works with the pizza chain's login.

In Claude Managed Agents (beta), the stored logins live in vaults, which are containers of credentials that Anthropic manages for the developer. A vault is attached to a session through the `vault_ids` parameter. The developer therefore keeps one vault per chain and supplies the pizza chain's vault ID in `vault_ids` for that chain's session, and the other vault's ID for the other chain. The same parameter applies whether the vault holds MCP credentials (OAuth or static bearer tokens) or `environment_variable` credentials. `GET /v1/vaults` lists the vaults when an ID has to be looked up.